Claude Desktop and the VS Code extension host Claude Code by having permission requests sent to the Agent SDK's `canUseTool` callback. In sessions of that kind, Claude Code runs your `Notification` hooks for permission requests left unanswered. From v2.1.233 on, an environment variable suppresses those hook runs: `CLAUDE_CODE_DISABLE_PERMISSION_PROMPT_NOTIFY_HOOKS` with the value `1`. Terminal sessions behave the same whether or not it is set. On Windows, this command sets it for every session once a new terminal is opened:

```batch
setx CLAUDE_CODE_DISABLE_PERMISSION_PROMPT_NOTIFY_HOOKS "1"
```